Two agreements govern a customer's use of the Workday connector in Claude. The End-User License Agreement, found at https://www.workday.com/en-us/legal/end-user-agreement.html, is one of them, and the customer's own Universal Main Subscription Agreement (UMSA) is the other. The connector that is subject to both appears in the Claude marketplace under the name Sana from Workday.